own-domain is a component of the WeInc plugin for Claude, intended for users who want their site on its own address. Example requests include "get a domain", "is this name available", "use my own domain" and "I want a proper link". WeInc's listing in the Claude marketplace states that the plugin lets users check a domain and connect their own.